# Review comments on a draft team guide to Claude connectors

The draft explains connectors, the links that let Claude find information and take actions in outside services, to colleagues on a Claude Team plan. Four lines need changes.

**Draft:** "If a service isn't in the Connectors directory, Claude can't connect to it."
**Comment:** This is too strong. A service with no directory listing can still be added as a connector when you have its server URL.

**Draft:** "Every listing has a connect button."
**Comment:** On Team and Enterprise plans, that depends on whether the connector has been added for the organization. If it hasn't, a member sees **Request**, or a note to ask an organization Owner, in place of the connect button.

**Draft:** "Once the connector is on, you're done."
**Comment:** Readers need the next step. With the connector's toggle on in a chat, they send a message that needs the service. Give them samples: "Summarize the open issues assigned to me" for an issue tracker, and "What's on my calendar tomorrow afternoon?" for a calendar connector.

**Draft:** "To sign Claude out of the service, switch the toggle off under **+** in the message box."
**Comment:** The toggle does not do that. With it off, Claude stops using the connector in that conversation, but the connector stays connected and Claude is still signed in to the service on the person's account. Rewrite the line to say that signing Claude out entirely means disconnecting the connector.